Lost connections, process restarts, tools that raise errors, sends that fail and interrupts that close a call early are all events that a Python client for Claude Managed Agents can meet. A basic loop over the event stream has no handling for the first two, halts on the third and fourth, and on the fifth executes the custom tool although its call was closed before the tool started. Those are the limits of the simple streaming loop. The pattern that covers all five is named the reference custom tool loop.